# Container runtimes for self-hosted Claude Managed Agents on Kubernetes

Self-hosted Claude Managed Agents runs agents' commands inside sandboxes, which on Kubernetes are pods. A container runtime is the software on a node that runs those pods, and the choice of runtime decides how far an agent's commands are kept from the node's kernel. Access to the self-hosted product is arranged through your Anthropic account team.

## Sandboxed runtimes

gVisor and Kata are sandboxed runtimes. Either one separates the commands that agents run from the kernel of the node underneath. Anthropic recommends that a Kubernetes deployment use one of the two.

## The standard runtime

Some nodes can run neither gVisor nor Kata. For those nodes, self-hosted Claude Managed Agents can run sandboxes under `runc`, the standard container runtime, which makes each sandbox an ordinary container.

The cost is weaker isolation. Commands that an agent runs under `runc` share the node's kernel. If the kernel has a flaw, an agent may be able to use it to gain control of the node, along with every pod that runs there.

## How a pod gets its runtime

Kubernetes has an object called a RuntimeClass. For sandbox pods it does two jobs: it picks the runtime, and it picks the nodes that the pods land on. A class for `runc` names `runc` as its handler and carries a `scheduling` block that directs sandbox pods to nodes set aside for them. That block has to stay in the definition, because sandboxes can otherwise end up next to your other workloads.